**Nervous beginner here. If Claude writes three browser actions and the second fails while the response is still streaming, does early start fire the third anyway?**

No. A failed call still stops that toolset's later calls in the turn. Early start (`run_tools_eagerly=True` with `stream=True` in Python, `runToolsEagerly: true` with `stream: true` in TypeScript) changes when the tool runner can begin a call, and the way the toolset runs it stays the same.

Calls go one at a time, in the order Claude wrote them. Your URL policy, file policy and `confirm` approval callback run before a call does, though `confirm` may be called while the response is still streaming. A call that has already started can't be taken back. The browser and computer toolset classes are in beta in both SDKs.